Compare two streamed tool calls in the Claude API under default settings. One passes `{"location": "Paris"}` and shows no noticeable delay. The other passes a 20K-token document, and the stream stays silent for multiple minutes. Both calls get the same treatment, and only the parameter size differs. File bodies and code blocks are affected just like documents. The cause is default buffering: the API collects and validates a whole tool-input parameter before it sends the first `input_json_delta` event for that parameter.